**I remember Claude Code chopping off the end of my auto memory file without saying a word. Does it still do that?**

The cutoff remains, but it is no longer unannounced. Before v2.1.210, if the auto memory index `MEMORY.md` grew past its read limit, Claude Code truncated it silently on the next load and gave no signal when the write happened. From v2.1.210 on, a write by Claude that leaves the index over 200 lines or 25KB succeeds and then produces an error telling Claude to shorten the file. Only the first 200 lines or 25KB load at session start, whichever comes first, so the overflow stays invisible until the index is trimmed. Look for the error in the transcript, because it goes to Claude and isn't printed as a terminal banner.